**How do I tell whether a local session in Claude's Compliance API came from Cowork, Claude Code, or something else on the desktop?**

Read the `product_surface` value in the response, which identifies the product. The local session endpoints (`/v1/compliance/apps/sessions/local`, Claude Enterprise only) use these values for products running on the user's machine:

- `cowork` means Cowork in Claude Desktop.
- `claude_code` means Claude Code, whether in the terminal, in Claude Desktop, or in an IDE extension.
- `claude_science` means the Claude Science desktop app.
- `claude_in_chrome` means Claude in Chrome's classic side panel and scheduled shortcuts.

Cowork and Claude Code coverage is stable, while Claude Science and Claude in Chrome are in beta. The Microsoft 365 and Google add-ins also appear here, under values starting with `office_agents`.